Repeated hook errors in Claude Code saying that an MCP tool's message or result was too large mean the answer has to shrink. There are two ways to shrink it. Whoever maintains the tool can have it return less data, or whoever configures the hook can ask for something smaller. The second route means editing the `tool` or `input` field of the `mcp_tool` hook, the handler that made the call.